**Common uses of `resume`**

`resume`, the Claude Agent SDK option (Python and TypeScript) that reopens a session by its ID, has three common uses. The first is following up on a completed task, so the agent acts on analysis it already did without re-reading files. The second is recovering from a run that stopped at a limit, such as `error_max_turns` or `error_max_budget_usd`. The third is restoring a conversation after a process restart, which requires an ID captured before shutdown.